**The environment selector and project folder control**

In the Claude desktop app's Code tab, the environment selector is the first control in the row under the prompt box. To begin a local Claude Code session, click it and pick the top entry in the **Local** group. Next, click the project folder control right beside it, select **Open folder…**, and choose your project's directory. A new session that displays the environment above the prompt box, rather than below it, indicates that you have the earlier layout.